**Q: We're a large company on a usage-based Claude Enterprise plan. How long was the 2026 activation credit offer open, and was there a cap on how many of our people could get it?**

Anthropic set the Claude Enterprise per-seat activation credits promotion to run from June 2 to July 2, 2026. It did have a ceiling: up to 10,000 seats per organization. The promotion gave eligible new Claude Code and Claude Cowork users on usage-based Claude Enterprise plans $1,000 in usage credits each, so an organization with more than 10,000 eligible newcomers would have hit the seat limit. Anthropic's changelog entry of June 2, 2026 also noted that terms applied to the offer.